**Q: My habit is to load every prompt with several sample outputs from the start, since I figure samples are always needed. Good practice?**

Anthropic recommends otherwise. "Best practices for prompt engineering for 2026" says examples aren't always necessary. It suggests them when the desired format is easier to show than describe, when you need a specific tone or style, when the task involves subtle patterns or conventions, or when simple instructions haven't produced consistent results. On quantity, the article advises starting with a single example, known as one-shot prompting. Add more, which is called few-shot prompting, only if the output still doesn't match your needs. The article credits examples with clarifying subtle requirements that are hard to express through description alone.